Because the playbook of a services firm looks nothing like that of a hardware distributor or a SaaS vendor, Anthropic's AI governance plugin starts by learning the company's business. A single sentence is enough: the product, the buyer, and the route to market, whether subscription, marketplace, channel or direct sales. Alternatively the user pastes a link, such as the latest 10-K, a Wikipedia article, an "about" page or the company site. This question opens the 3-4 minute segment called "Builder, deployer, or both?", Part 1 of the ai-governance-legal cold-start interview.